**Q: I switched from Claude Sonnet 4.6 to Claude Sonnet 5 and I'm suddenly getting thinking blocks. I never send a thinking field, and I thought thinking was opt-in.**

Your expectation matches Claude Sonnet 4.6, where requests without a `thinking` field ran without thinking. The default changed on Claude Sonnet 5: adaptive thinking is on by default, so the same requests now run with it.

To turn thinking off entirely on Claude Sonnet 5, pass this in the request:

```text
thinking: {type: "disabled"}
```

Before disabling it, consider trying thinking on with a lower level of the effort parameter, which trades intelligence against token spend. If you keep thinking on, revisit `max_tokens`, because it is a hard limit covering thinking plus response text.